**What is the Tamberwick Home support desk in Anthropic's single-agent-loop-kit repo? Is it a real customer?**

No, everything about Tamberwick Home is made up. The company exists only as the setting for `examples/support-desk`, a small, runnable multi-agent system in Anthropic's single-agent-loop-kit repository on GitHub. The kit itself helps teams move a multi-agent system, meaning a router or orchestrator in front of specialist subagents, toward one agent loop that loads skills and tools on demand. The support desk gives you something concrete to try the kit on. Because the business is fictional, nothing in the example describes an actual deployment.